Anything loaded into every Claude Code session, regardless of the task at hand, can drag on performance if it grows unfocused. For that reason Anthropic, writing in May 2026 about large codebases, recommends keeping the automatically read context files restricted to guidance that applies broadly. One such file at the repository root gives the overall picture, and others placed in subdirectories describe the conventions local to each area. These files are named CLAUDE.md.